Zero data retention (ZDR) on the Claude API prevents customer prompts and responses from being stored at rest after the API response is returned, except where needed to comply with law or combat misuse. HIPAA readiness works differently: data can be retained, with safeguards for protected health information (PHI). The two arrangements cover different feature sets. HIPAA-ready API access is designed as an alternative to ZDR for organizations handling PHI, so ZDR is not also needed.